**Q: I was hoping to have an RTMS bot post a chat message and start the recording once it hears a keyword. That should work, shouldn't it?**

Not with RTMS. According to the comparison in the Zoom plugin from Anthropic's knowledge-work-plugins repository, a Zoom RTMS (Real-Time Media Streams) bot is an invisible, read-only service. It cannot interact with the meeting, and its recording control is listed as "None (read-only)". Both abilities you want belong to the other option, a Zoom Meeting SDK bot. The plugin describes that bot as a visible participant that can send chat and reactions and has full recording control, covering local, cloud and raw recording.